# Handover note: our Managed Agents calls without an SDK

To whoever takes over the deployment scripts: the job that talks to Claude Managed Agents uses no SDK at all. It is bash and cURL, which is enough for this API.

**Credentials.** The API key is exported as the environment variable `ANTHROPIC_API_KEY` and travels in the `x-api-key` header. Request bodies are JSON, so each call also declares `Content-Type: application/json`.

**Version and beta headers.** Managed Agents is reached through a beta header, `anthropic-beta: managed-agents-2026-04-01`, sent alongside `anthropic-version: 2026-10-21`. The two dates differ, so copy them carefully. We keep all four headers in one bash array:

```bash
export ANTHROPIC_API_KEY="your-api-key"

HEADERS=(
  -H "Content-Type: application/json"
  -H "x-api-key: $ANTHROPIC_API_KEY"
  -H "anthropic-version: 2026-10-21"
  -H "anthropic-beta: managed-agents-2026-04-01"
)
```

Each cURL command then expands the array with `"${HEADERS[@]}"`.

**What the scripts send.** There are three sorts of `POST`, all to `https://api.anthropic.com`. A request to `/v1/environments` makes an environment, a request to `/v1/agents` makes an agent, and a request to `/v1/sessions` starts a session. The session body ties the other two together by naming the agent in `agent` and the environment in `environment_id`.

**Looking at a run.** Every session has a trace, and its address is built from the workspace and the session ID. For a session called `sesn_abc123` under a key in the Default workspace, it is:

`https://platform.claude.com/workspaces/default/agents/sessions/sesn_abc123`

If the key we use ever belongs to a different workspace, put that workspace's ID where `default` stands.